**A 429 that retries and customers can't clear**

Resending doesn't get past it, paying for the request yourself doesn't either, and asking the customer to raise their spend cap for your app changes nothing. Those traits describe the Claude API refusal that an app using linked billing (beta) receives when its own organization hits its usage tier's monthly spend cap: 429 `enforced_spend_limit_reached`. The ways forward are a higher monthly spend cap for your organization or the start of the next UTC month.